**Clicks landing slightly off target? Check what comes first**

One cheap adjustment for imprecise clicks is to look at how each user message is assembled. Describing the target before the model processes the picture improves click accuracy, so a message that leads with the screenshot and follows with the instruction is in the weaker order. Swap them so that the text precedes the image in the `content` array. The advice is for the computer use tool on the Claude API, where Claude models such as Claude Sonnet 5.5 click on positions they identify in screenshots.